The `let result = async { ... }.await;` block in `main` wraps the connect and chat steps of the Rust client in the Model Context Protocol (MCP) "Build an MCP client" tutorial. Any error from those steps is held in `result`. The function next calls `client.cleanup().await`, which stops the MCP session, and propagates errors only afterwards, so cleanup runs before exit.

```rust
let result = async {
    client.connect_to_server(&server_args).await?;
    // ...
    client.chat_loop().await
}
.await;

let cleanup_result = client.cleanup().await;

result?;
cleanup_result?;
```